After swapping the model behind an app's code-review endpoint, a team should test again before keeping the old token-spend setting, because Claude models are each calibrated in their own way. The same advice applies when the model stays put and the team is adjusting how one route performs. In both situations the test repeats one prompt across all the levels that the model offers and records token counts and duration. The setting under test is effort, and the test is called an effort sweep.